**Q: Shell quoting keeps mangling my MCP config. It's already saved in `server.json`. Can Claude Code read it from a pipe?**

On Claude Code v2.1.327 or later, yes. Pass `-` where the JSON argument of `claude mcp add-json` would normally go, and pipe the file in:

```bash
cat server.json | claude mcp add-json <name> -
```

Replace `<name>` with the name you want the server to have. Run the command outside a Claude Code session, which is a requirement of the piped form. The content still has to conform to the MCP server configuration schema. On versions before v2.1.327, use the inline form, `claude mcp add-json <name> '<json>'`, and escape the JSON properly for your shell.